An IT administrator at a university has to give hundreds of staff members the same connected tool in Claude. Walking each person through setup would take weeks, and staff are already sorted into groups in the campus sign-in system.

Enterprise-managed auth, which Anthropic shipped in Claude in 2026, fits this job. It lets admins provision MCP connectors (connectors built on the Model Context Protocol) for their whole organization through their identity provider, or IdP. It works in three steps:

1. The admin authorizes a connector once.
2. Users inherit access through their existing IdP groups.
3. The connector is connected on first login.

Anthropic describes the result as zero-touch setup for the end user. The administrator does the single authorization, and staff find the connector ready when they first log in.